# How to confirm an admin setting change through the Claude Compliance API

After changing an organization setting, you can check how it was recorded in the compliance activity feed.

1. Call `GET /v1/compliance/activities` and continue paging until `has_more` is `false`. A page with fewer than `limit` activities is not necessarily the last.
2. Find the `ClaudeOrganizationSettingsUpdated` activity and open its `updates` array.
3. Locate the entry whose `type` matches the setting, then compare `previous_value` with `current_value`. Either field can be absent or null.
4. Interpret the values by the rule for that type. Four common checks follow.

**You turned off Claude Desktop "Auto-updates".** Look for `claude_desktop_auto_updates_disabled` and expect a `current_value` of true. The type is named for the disabled state, so true means the app no longer downloads and installs new versions on its own. False or null would mean "Auto-updates" is on.

**You chose "Block all desktop extensions" in Claude Desktop settings.** Expect `claude_desktop_extensions_blocked` with true. The organization's desktop extension allowlist gives no exemption, because this option blocks every desktop extension. Clearing the option is logged under the same type, and false or null means it is not chosen.

**You changed whether members can share product feedback with Anthropic.** The entry is `product_feedback_enabled`, a boolean. Seeing null as the earlier value is normal when nobody had set it for the organization.

**You changed Claude Duet's use of usage credits.** The entry is `claude_duet_proactive_usage_credits_enabled`. It governs whether Duet's scheduled morning briefs and check-ins can draw on usage credits when a member has reached a usage limit. If `previous_value` is null, the setting was unset and the organization's default was in effect until your change.